Before the lifts open, a ski-resort trail advisor gets its long terrain guide loaded with an advance call to Claude. The developer has been composing a realistic sample question about snow conditions for that call, and a colleague suggests sending a single space instead.

Neither is right for prompt cache pre-warming, where a Messages API request with `max_tokens: 0` stores the prefix marked by `cache_control`. The user message there is only a placeholder. It can be any string with non-whitespace content, which rules out the space, and realism gains nothing because the content is read into the model but never answered. One word does the job:

```json
"messages": [{"role": "user", "content": "warmup"}]
```

The breakpoint stays on the terrain guide in the system prompt, not on this placeholder, so that skiers' real questions can hit the entry.